**Closing the path around the SSRF blocklist in MCP webhooks**

A callback URL might pass the server's IP check and then reply by sending the request somewhere else, such as an internal address the blocklist was meant to keep out of reach. For servers implementing the MCP Events extension (SEP-3415, Final, created 2026-10-05), that route is closed with a MUST NOT requirement. The delivery request does not continue to the new location: webhook deliveries never follow HTTP redirects.